**Knowing when a session stops, and cleaning up afterward**

Three moments in a session's life merit an alert: termination, hitting the budget cap, and going idle. The idle case also calls for a look at the cause. Afterward, copy events worth keeping into logs you own and remove unneeded sessions, because transcripts persist until deleted. In Claude Managed Agents, which is in beta, the alerts are built on webhooks and the cleanup is done through session deletion.